Session Events is an example page in the cobrowse-sdk skill of the Zoom plugin, a partner-built Claude plugin kept in Anthropic's knowledge-work-plugins GitHub repository. The file sits at `partner-built/zoom-plugin/skills/cobrowse-sdk/examples/session-events.md`. Its advice is to use the SDK's session events for two linked jobs: tracking lifecycle transitions, meaning the points at which a session moves from one stage to another, and updating the application's UI to match. For further detail, the page refers readers to the official API and Features documentation.